**An unfamiliar block in stored history**

Jonas replays saved conversations for a newsroom research tool. One assistant turn contains a non-text block with `from` and `to` models, and his new request uses a different `model`. He is tempted to delete the block, fearing a mismatch or clutter in the prompt.

In the Claude beta Messages API this is a `fallback` block, which marks the boundary between content produced before and after a fallback hop. Echoed back from a prior response, it is accepted in `messages[].content` and is not rendered into the prompt. It is not validated against the request's `fallbacks` chain or top-level `model`.

Jonas should keep it in its original position. When thinking runs flank the boundary, omitting the block gets the request rejected, and so does moving it into the middle of a single run. Separately, some blocks before the turn's final `fallback` block must be left out.